A build engineer named Tomasz turned on the sandbox in Claude Code for a fleet of automation machines. Weeks later he found that on one machine the sandbox had never been able to start, and Claude Code had simply carried on without it. He would rather have the job stop loudly than continue in a mode he did not choose.

The setting he needs is `sandbox.failIfUnavailable`, which Claude Code 2.1.83 added on March 25, 2026. It made Claude Code exit with an error when the sandbox was enabled but could not start, instead of running unsandboxed.

Tomasz keeps the sandbox enabled and turns on `sandbox.failIfUnavailable` in his Claude Code settings. A machine with a broken sandbox then produces an error and exits, so the failed job points him to the problem.